**What to assign a new agent teammate first**

A newly added AI agent should begin with a single job that is visible to the team, not a long list of duties. Human oversight comes with it: for a few days at the start, someone reads the output and tells the agent how well it is working. Claude Academy's course "Building effective human-agent teams" offers a morning briefing sent to the whole team as a great task for this purpose.